**Footnote labels: is a title guaranteed?**

*I print `title` as the footnote text for every citation that Claude makes to my search results. Safe?*

Handle the null case. In a citation to a `search_result` block, `title` can be a string or null, whereas `source` is always a string. Both values are repeated from the block you sent in the Messages API request, so `source` makes a dependable fallback label. You can recognize these citations by `type`, which is always `"search_result_location"`.

In Python, with the citation held as a dictionary:

```python
if citation["type"] == "search_result_location":
    label = citation["title"] or citation["source"]
```

If your block had `source` set to `kb://article-1234`, that same string comes back in the citation. `title` is a required field when you send a search result, even though the citation's copy is nullable.